**Limiting a credential to certain Claude Tag channels**

An admin may want Claude to use an API token in some Slack channels and not in others. An environment variable can't draw that line within an environment, since all sessions on it read the value. Claude Tag handles the need through bundles: store the token in a connector and put the connector in a bundle. The connector goes wherever the bundle goes, so access is decided one channel at a time.